Before letting the sales team use Claude with live orders, a warehouse manager at a pet supply distributor wants to know which operations could change records rather than just look them up.

The Pipe17 connector in the Claude marketplace lists its tools by name, and the action tools among them include these three:

```
cancel-order
create-sales-order
fulfill-order
```

They line up with what the listing says Claude can do in Pipe17 besides reading data: create sales orders, update or cancel orders, and record fulfillments. For cancellations, the listing says Claude starts with a summary of what will change and asks the user to confirm before going ahead. Many other listed tools, such as `get-order` and `get-inventory`, carry names beginning with `get-`. Claude acts as the signed-in Pipe17 user when it uses the connector.